**Running Claude immediately or on mention**

Getting Claude to start work at once in a GitHub workflow, with nobody tagging it, takes only a `prompt` input:

```yaml
prompt: "Review this PR for security vulnerabilities"
```

That selects automation mode. Leaving the input out selects interactive mode, in which nothing happens until someone writes @claude in a comment. Because the presence or absence of `prompt` settles the choice, there is no mode to set by hand. This is the automatic mode detection of Claude Code Action (`anthropics/claude-code-action`).